Hana writes the internal handbook for a game studio's platform team. She is drafting an inventory of the places that receive event notifications from Anthropic and needs to know which columns she can fill from Terraform.

The `anthropic_beta_organization_webhooks` data source in the public beta Anthropic Terraform provider returns one entry in `items` per webhook endpoint. Every entry has nine read-only attributes: `created_at`, `description`, `disabled_reason`, `enabled_events`, `id`, `name`, `state`, `updated_at` and `url`.

For identification, Hana can use `id`, the short label in `name` and the notes in `description`. Delivery details come from `url`, marked Sensitive, and from `enabled_events`, the event types delivered. Status comes from `state` and `disabled_reason`, and the two timestamps record creation and last change. Because all nine are read-only, she reads them from the data source and cannot set them there.